Fixing a bug through the Claude API's text editor tool might involve Claude listing a folder, swapping a faulty string, adding a line after another one, and writing a new test file. Those steps map to `view`, `str_replace`, `insert` and `create`, the last of which also overwrites a file that exists. Whichever one arrives, the developer's code first verifies that the accompanying `path`, which is untrusted, stays within the project root. The chosen operation is found in the `tool_use` block at `tool_use.input.command`.